# Practice problems: MCP tunnels in Claude Enterprise

These exercises cover an MCP tunnel whose stack runs on Kubernetes and whose MCP servers are added to claude.ai as custom connectors.

**Problem 1.** The tunnel's page shows the domain `abc123.tunnel.anthropic.com`. A server has the route name `wiki` and the path `/mcp`. What is its connector URL, and how many connectors do three servers need?

*Answer:* `https://wiki.abc123.tunnel.anthropic.com/mcp`, which is route name, then tunnel domain, then path. Three servers need three connectors, one each.

**Problem 2.** You run this search of the tunnel client's log:

```bash
kubectl -n mcp-tunnel logs -l app.kubernetes.io/component=gateway -c tunnel-client --prefix --tail=-1 |
  grep -E "relay authenticated|at capacity"
```

It returns `relay authenticated` lines that list your route names, along with one `at capacity` line. Does the check pass?

*Answer:* No. The first message shows that Anthropic accepted the connect token, but a passing result has no `at capacity` line at all.

**Problem 3.** A server's OAuth authorization server has a source-IP allowlist that blocks Anthropic. It has a route on the tunnel, and split metadata is published. What comes before the standard connector steps?

*Answer:* Open the MCP server's `/.well-known/oauth-protected-resource` document and confirm that `authorization_servers` lists that route's hostname, because sign-in can fail otherwise. Edit the document if the hostname is missing. The same check applies to an authorization server inside your network.

**Problem 4.** A tunnel runs on three clusters. After one tool call, a single cluster's `mcp-proxy` (proxy) log shows `request completed` with status `200`. Is verification finished?

*Answer:* Not unless your procedure names that install as the one to test. Otherwise, read the log on all three and repeat the call until each shows a new line.